A firm associate setting up the litigation-legal plugin is not asked about portfolios, outside counsel, board memos or solo economics. Those questions are skipped in favor of Parts A–D, the Firm-associate path, with case theory and seed briefs. An in-house user gets the reverse: Pillars 1–3, with reserves and board memos, and none of the firm-associate or solo material. Someone whose role is `other` describes it in one sentence and is placed on the closest branch. This routing is defined by the branching rules of the cold-start-interview skill in the GitHub repository anthropics/claude-for-legal.